Skiers ask a resort's chat app things like "How deep is the snow at the summit, and is the gondola running?" The app reliably reports snow depth and ignores the gondola. Its code reads the first request for action in each Claude API response and skips the rest.

A response with `stop_reason: "tool_use"` means Claude wants client tools run, that is, tools whose code executes in the developer's application. One such response can hold one or more `tool_use` blocks, each naming a tool and giving its arguments. A two-part question can therefore produce two blocks at once.

The fix is to go through every `tool_use` block in the response, run the snow lookup and the lift lookup, and format each output as a `tool_result` block. Those blocks go back to Claude in a user message on the next request.